Seeing the write access list and the read-only list of a Claude Tag Bundle, which govern Claude's GitHub access in Slack, takes a single call to the beta Claude Tag API for Claude Enterprise organizations. The result looks like this, with writable entries under `repositories`:

```json
{
  "type": "bundle_repositories",
  "bundle_id": "capp_011CZkZjLP1cWxj5EtMmdgbq",
  "repositories": ["acme-labs/*", "acme/api"],
  "read_only_repositories": ["acme/docs"]
}
```

In Python, the call that produces it is `retrieve`:

```python
result = client.beta.organization.claude_tag.bundles.repositories.retrieve(
    "capp_011CZkZjLP1cWxj5EtMmdgbq"
)
```